**What does a good test-first prompt look like for a Claude Code cloud session? Mine tend to be one vague line.**

List concrete requirements, then ask for tests before the implementation. A cloud session runs on cloud infrastructure without your active supervision, so the prompt should define the expected behavior. This one uses test-driven development (TDD) to add rate limiting:

```
Add rate limiting to the /api/search endpoint.

The rate limiter should:
- Allow 100 requests per minute per API key
- Return 429 status when limit exceeded
- Reset limits after 60 seconds
- Track different API keys independently

Use a TDD approach: write comprehensive tests first, then implement the rate limiting logic to pass them.
```

The limit, status code, reset window and per-key tracking give Claude specific behavior to test and then implement.